A data analyst at a game studio is drawing a timeline of skill rollouts, with an arrow from the old version to the new one. Some arrows point to themselves, and some have no starting point.

Both cases are expected in the `claude_skill_served_version_updated` activity from the Claude API's `GET /v1/compliance/activities` endpoint. The served version is the one members get, and `to_skill_version` is its number after the update. The optional `from_skill_version` is the number before the update. It equals `to_skill_version` when that version was already being served, and it is unset when the skill had no served version or the number could not be read.

To label each arrow, the analyst can use `trigger` ("library_publish", "manual", "save" or "unspecified") and `scope` ("organization", "personal" or "unspecified"). Skills that work as plugins are recorded as `claude_plugin_served_version_updated` instead.